The side-by-side transcript view is an extra on a custom hillclimb results page, not one of its standard parts. The page is an HTML file built in addition to `report.html` while a Claude app is improved round by round against an eval, and by default it keeps transcripts as links. The view is added when the user asks for it. Transcripts from the held-out test split are still never embedded, with or without the view.